"Just delete it" is the first suggestion when an unfamiliar entry shows up in the certificate list of an auction house's MCP tunnel in Claude Enterprise. The cataloging assistant's developers compared fingerprints after revoking a setup token, and one certificate authority (CA) under **Certificates** on the tunnel's page matches nothing that anyone remembers.

The developers should work with an Owner and follow the procedure Revoke an unused certificate. It begins by ruling out a harmless explanation: an old CA that one of the installs still serves.

What happens next depends on that check. If it leaves the CA unexplained, the team must also carry out the response to a compromised MCP tunnel. The Owner having revoked the CA doesn't remove that obligation. An unrevoked, unexpired setup token lets its holder add a CA, which is why an unknown entry matters.